An authentication failure right after you edited your testers may trace back to that edit. In Linked billing, a beta feature of Claude Platform OAuth, taking someone off an app's **Test users** list ends the connections they approved. Requests billing those organizations can then be refused with `user_profile_billing_not_authorized`. When a request still presents the access token of one of those connections, the response can be `401 authentication_error` in its place.